A furniture shop owner has asked Claude for a short promotional video, and Claude has just rendered an edited still that will guide the clip. How should Claude ask her whether the picture is right? The QuickDesign skill, in the anthropics/claude-plugins-community repository, makes one thing a hard requirement: the approval message for a banana edit (an image edit made with Nano Banana before Seedance turns it into video) must carry the file path and/or the public URL, and both when available. A verbal description alone is never enough. She opens the file natively, in Finder, Preview or a browser, and does not see the inline render that the agent viewed with the Read tool.

```
Path : /Users/enes/Downloads/funtle-seg1-edit.png
URL  : https://tempfile.aiquickdraw.com/vnp/220afa84...jpeg
```

The URL line is dropped if nothing is uploaded yet, and the path line is dropped if the image exists only remotely.